# Ordinary tool results and async tool results compared

Developers adding async tools to an existing Claude API tool loop can reuse most of their `tool_result` code. With async tools, available on models that support them, a custom tool call's first result can have `"status": "running"`, and later results point back to the call through the same `tool_use_id`. The differences are in a few specific places.

| Topic | Rule for an async call |
| --- | --- |
| `content` | Same rules as any `tool_result` block, except that running and late results can't hold `tool_reference` blocks |
| Results per message | One for each call |
| Between two results of a call | A response from Claude |
| After the final result | Nothing; later output is dropped |
| Tool definition | Present in every later request of the conversation |

**Content.** The `tool_reference` restriction is the only content difference. A tool that produces those blocks delivers them once it has finished, in one final result that serves as the call's first result.

**Spacing.** Two back-to-back `user` messages don't count as separation, since the API merges them.

**History.** An async call's blocks are spread over several messages, and they depend on each other. For a running call, `messages` retain the call and every result. For an ended call, the call and its first result remain until no later result of that call is left in `messages`.

**Definitions.** Removing the tool from a later request causes a 400 error, and this holds after the call has ended too. Mid-conversation tool changes are the way to stop Claude from calling the tool.

**Trust.** A late result is tool output like any other and is handled as untrusted, whether or not it echoes the job ID.